**Outgrowing the Claude Enterprise report endpoints**

Two separate connectors feed a logistics software vendor's spend tool: one for its Claude Enterprise organization and one for its Claude Console organization. The maintainer would rather keep a single codebase.

That is one of five reasons for a Claude Enterprise organization to move from the legacy `usage_report`, `cost_report`, `user_usage_report` and `user_cost_report` endpoints to `/analytics/usage` and `/analytics/cost`, the beta Usage and Cost Analytics API:

* One integration also serves Claude Console organizations.
* Every group appears in every time bucket, rather than the top 100 per bucket.
* Both usage and cost can be grouped by `actor` (the identity behind a request) or `actor_type` together with other dimensions.
* Rows are ranked by a chosen metric across the whole range, or ordered by time bucket.
* Usage and cost split by claude.ai project and project tag, if the organization has access to project tags.

The legacy endpoints remain supported.